Product titles for an online fabric store are one-line jobs, so the Java developer tells Claude Sonnet 5.6 to skip its reasoning. The call returns a 400. Lowering the effort level gives the same error, and so does offering a very small token allowance for reasoning.

On Claude Opus 5.6, Claude Sonnet 5.6 and Claude Opus 5.5, thinking is always on. The Claude API rejects `ThinkingConfigDisabled` with a 400 at every effort level on these three models, and it rejects a thinking budget too. Two forms are valid in the Java SDK and are equivalent: leave out `.thinking(...)`, or send `ThinkingConfigAdaptive`, in which Claude decides when and how much to think.

For light work such as titles, depth is turned down through effort, which defaults to `medium` on these models:

```java
// no .thinking(...) call
.outputConfig(OutputConfig.builder()
    .effort(OutputConfig.Effort.LOW)
    .build())
```